Self-hosted Claude Managed Agents is available on request, and the request goes to your Anthropic account team. If you belong to a Claude Console organization that has been granted access already, sign in to the Claude Console at `https://platform.claude.com` and switch to that organization. Otherwise, contact the account team to ask for access.